The security requirement for prompts in the Model Context Protocol (MCP), version 2026-07-28, is that implementations MUST carefully validate all prompt inputs and outputs. Prompts are the templates of structured messages and instructions that servers expose to clients. The validation exists to prevent injection attacks or unauthorized access to resources, and it applies to outputs as well as inputs.